**The three statements compared: what the 3-statement-model skill checks on each**

After a template is populated, the 3-statement-model skill in Anthropic's anthropics/financial-services repository has Claude validate each financial statement separately.

**The Income Statement is tested for accuracy and logic.** Revenue for historical periods must match source data, and expense line items must sum to reported totals. The subtotals Gross Profit, EBIT, EBT and Net Income must calculate correctly. Tax logic has to handle losses correctly, forecast drivers have to reference the assumptions tab with no hardcodes, and period-over-period changes should be directionally reasonable.

**The Balance Sheet has a primary check.** Assets = Liabilities + Equity must hold in every period. Cash must match ending cash on the Cash Flow Statement. Working capital accounts tie to supporting schedules and debt balances tie to the debt schedule, in each case if applicable. Signs must be appropriate, with assets positive and most liabilities positive. Retained earnings (RE) must roll forward correctly:

```
Prior RE + Net Income - Dividends +/- Adjustments = Ending RE
```

**The Cash Flow Statement is tested mostly against other sheets.** Net Income at the top of cash flow from operations (CFO) must equal Income Statement Net Income. Non-cash add-backs such as D&A and SBC tie to their source schedules or statements. CapEx ties to the PP&E schedule or fixed asset roll-forward, and financing activities tie to changes in debt and equity accounts on the Balance Sheet. An increase in a working capital asset is a use of cash and carries a negative sign. Ending cash matches Balance Sheet cash, and beginning cash equals the prior period's ending cash.